A solo in-house lawyer at a startup has linked only the shared drive to Claude, and he fears that a supplier check will look complete when it is not. The vendor-check skill of Anthropic's Legal Productivity Plugin (anthropics/knowledge-work-plugins) tells Claude to note the gap when key systems are not connected via MCP. Without a CLM (Contract Lifecycle Management system), Claude suggests checking the CLM manually and reports what other systems held. Without email, it suggests searching for "[vendor name] agreement" or "[vendor name] NDA". A missing CRM or document store is noted as well. Claude is told always to state which sources were checked and which were not, so the user knows the report's completeness. If no agreements turn up, it says so clearly and asks whether they are stored elsewhere.